MCP tunnel proxies in Claude Enterprise run in your network, where they decrypt Model Context Protocol (MCP) requests from Anthropic and forward them along routes to your MCP servers. A proxy never checks who is calling it. Whatever process can open a connection to the proxy, including one that lives inside your own network, can get through to the servers behind it. The tunnel contributes no credentials on the server side either, since it doesn't authenticate to your MCP servers.